**What's the practical difference between `default`, `acceptEdits`, `auto` and `bypassPermissions` for a Claude Code subagent?**

They are values of the `permissionMode` frontmatter field, and they differ in what gets approved without you:

- `default` is Manual mode, so the subagent prompts for permission.
- `acceptEdits` automatically accepts file edits and common filesystem commands, as long as the paths are in the working directory or in `additionalDirectories`.
- `auto` hands commands and writes to protected directories to a background classifier for review.
- `bypassPermissions` skips permission prompts, but a subagent gets this mode only if the main conversation is in it too.

Your value applies when the main conversation is in `default` or `dontAsk` mode. A main conversation in `acceptEdits`, auto mode or `bypassPermissions` passes its own mode to the subagent, and one in `plan` mode keeps the subagent in plan mode unless it is an agent team teammate.